**Is there a percent-complete value for Claude Academy courses somewhere in the Admin API's enrollment data? A progress bar per learner would be great.**

There isn't one. The enrollments from `GET /v1/organizations/academy/enrollments` leave out four kinds of learning detail: scores, quiz attempts, time spent, and progress through a course's lessons. A lesson-by-lesson progress bar can't be built from them, and neither can a ranking by score or by hours studied.

What an enrollment does report is coarser. Its `status.type` tells you how far the member got, with values such as `enrolled`, `in_progress`, `completed` and `withdrawn`, and `badge_issued_at` shows when the member got the course's badge, or `null` if they don't have it.